# Decision guide: threshold compaction across the three AWS offerings

Threshold compaction automatically summarizes older conversation context once input tokens reach a trigger. It is in beta on Amazon Bedrock, Amazon Bedrock (bedrock-runtime) and Claude Platform on AWS, but the three differ in which APIs and models are listed.

**Do you need Managed Agents?** Among these three, only Claude Platform on AWS lists compaction for Managed Agents. Both Bedrock offerings list it for the Messages API alone.

**Do you need a Claude Mythos model?** Claude Platform on AWS lists none for this feature. Amazon Bedrock has Claude Mythos 5.1 and 5, while bedrock-runtime has Claude Mythos 5.2 and 5.1.

**Do you need Claude Fable 5.2, Opus 5.6 or Sonnet 5.6?** These are listed on bedrock-runtime and on Claude Platform on AWS, and are absent from the Amazon Bedrock list. The same is true of Claude Opus 4.6 and Claude Sonnet 4.6.

**Do you need Claude Haiku 4.5?** It appears only for Managed Agents, which on AWS means Claude Platform on AWS.

The Messages API lists in full:

| Family | Amazon Bedrock | Amazon Bedrock (bedrock-runtime) | Claude Platform on AWS |
| --- | --- | --- | --- |
| Claude Fable | 5.1, 5 | 5.2, 5.1, 5 | 5.2, 5.1, 5 |
| Claude Mythos | 5.1, 5 | 5.2, 5.1 | none |
| Claude Opus | 5.5, 5, 4.8, 4.7 | 5.6, 5.5, 5, 4.8, 4.7, 4.6 | 5.6, 5.5, 5, 4.8, 4.7, 4.6 |
| Claude Sonnet | 5.5, 5 | 5.6, 5.5, 5, 4.6 | 5.6, 5.5, 5, 4.6 |
| Claude Haiku | 5.5 | 5.5 | 5.5 |

For Managed Agents on Claude Platform on AWS, take the right-hand column and add Claude Haiku 4.5.